Out of habit, a support writer pressed the Up arrow in an empty message box to recall what he had just typed. Focus jumped to the conversation, and his prompt didn't come back. His employer used Claude Desktop in a third-party deployment.

Claude Desktop v6.28899.2 (2026-11-19) reassigned that key. In Chat and Cowork, the Up arrow in an empty message box now moved focus to the last message.

Bringing back the last prompt took a different shortcut: Cmd+Up, or Ctrl+Up on Windows and Linux. People using JAWS pressed Insert+3 first and then Ctrl+Up. The writer, on a Windows laptop without JAWS, needed only Ctrl+Up to recover his prompt.